**Briefing: Medidata's MCP Connector for Claude**

Medidata appears in the Claude marketplace under the short description "Clinical trial software and site ranking tools." The product behind that listing is Medidata's MCP Connector for Claude, and it is built for Medidata users. The listing offers an "Add to Claude" link.

*What the connector provides.* The listing describes two tools for Medidata users. One is called Platform Help and the other is called Predictive Site Ranking.

*What Platform Help does.* Platform Help gives users a way to query Medidata's platform documentation. A user with a question about a Medidata product can look for the answer there, and the listing gives Rave EDC, Data Connect and Clinical Data Studio as examples of the products covered. The wording is "products like" these three, so they are offered as examples and not as a complete catalog.

*Which tool names are listed.* Apart from the two named offerings, the marketplace page has a Tools list with three identifiers:

- `search_support_documentation`
- `get_ranked_sites`
- `get_supported_disease_areas`

*Keeping the counts straight.* The word "tools" is used at two levels on the Medidata listing. Its descriptive text counts two, Platform Help and Predictive Site Ranking, while its Tools list holds three callable names. Both counts describe the same connector.